Midway through a deal, a corporate development analyst asks the general counsel whether he can forward the unfinished list of key contracts, along with the internal table of pending approvals, to an outside contact.

The material-contract-schedule skill in anthropics/claude-for-legal carries a warning that applies here. According to the skill, the consent overlay (its internal table of which scheduled contracts need consent) and any pre-delivery working draft of the material contracts schedule are derived from privileged diligence materials. Because of that origin, they inherit the privilege and confidentiality status of those materials. In the skill's words, "distribution beyond the privilege circle can waive privilege." Before either document is sent, the general counsel has to ask whether the recipient sits inside that circle. The warning covers both items the analyst named, since one is the overlay and the other is a working draft that has not yet been delivered.